Jun is drafting a press release for his language-tutoring app, newly included in an Anthropic directory, and the working headline reads "Endorsed by Anthropic." He cannot publish it as written. The Anthropic Software Directory Terms, which he accepted by submitting the app, bar submitters from making any statement regarding the Anthropic Services that suggests partnership with, sponsorship by, or endorsement by Anthropic, unless Anthropic has given prior written approval. Both qualifiers matter for Jun: the approval must come before the statement, and it must be in writing. Softer wording does not avoid the rule if it still suggests one of those three relationships. Separately, the terms require him to comply with Anthropic's Trademark Guidelines at all times. Jun can either drop the endorsement claim or obtain Anthropic's written approval first.